**Q: A colleague says that any paid Claude plan lets us pipe activity from the Claude add-ins for Excel, PowerPoint, Word, and Outlook into our own telemetry setup. Is that accurate?**

Your colleague has merged two separate conditions. Any paid plan gives Mac and Windows users access to the four add-ins, but Anthropic describes the telemetry streaming as available on the Enterprise plan. An organization on Enterprise can stream three kinds of data from Claude for Excel, PowerPoint, Word, and Outlook: prompts, tool calls, and document references. The destination is the organization's own OpenTelemetry collector, the component that receives the streamed data.